The sole engineer at a recipe startup is tired of juggling separate credentials for every AI model she tests, and she worries about her app stalling when a model request can't be served. Vercel AI Gateway addresses both complaints. According to Vercel's listing on the Claude Marketplace, the gateway gives one API key to access hundreds of models, including Fable, Opus, and Sonnet. The listing also promises automatic failover, so she would not have to switch over by hand, and it states that there are no extra fees. Vercel presents AI Gateway as one of its primitives that can be plugged in to Claude, alongside Vercel Sandbox. In practice she would keep a single key in place of many.